A manuscript reviewer asks a postdoc how she knows her scoring pipeline would not rate a nonsense sequence just as highly as her designed binders. Check A3 of Anthropic's binder-gauntlet skill answers this by running controls through the identical protocol used for the designs.

The positives are a natural partner or known binder of the target, extracted from a deposited complex if one exists, plus an engineered high-affinity variant if one is public. There are three kinds of negative: composition-preserving scrambles of several designs, a well-folded unrelated protein of similar size, and a decoy target. For the decoy, the designs are folded against an unrelated protein of the same fold class as the target.

The report shows the score distributions and where each design falls, and a design that scores with the negatives fails. Controls show that the pipeline is not trivially fooled; they do not show that designs bind.